Sometimes Claude for Excel, PowerPoint, and Word fails to load the list of Microsoft Purview labels that an Enterprise plan organization blocks through sensitivity label blocking. If the device has already learned that the organization blocks labels, the task pane reports the failure, and the user should check their connection before selecting "Try again". The wording on screen in this case is "Can't check your organization's policy".